**Proxy-only subnet for Claude apps gateway's internal GKE Ingress**

A proxy-only subnet is a prerequisite of the internal Ingress, class `gce-internal`, that fronts Claude apps gateway on GKE. It has to exist on the gateway's VPC and in the same region as the deployment. A firewall rule goes with it, allowing traffic from that subnet to port `8080` on the gateway pods, which is the port set in `listen.port` of the example `gateway.yaml`. Google's internal Ingress guide for GKE describes how to create both the subnet and the rule.